Node.js developers who need a Zoom Video SDK token can follow the Session Join Pattern guide in the partner-built Zoom plugin, which loads `jsonwebtoken` and signs with `jwt.sign(payload, sdkSecret)`. The issue time comes from `Math.floor(Date.now() / 1000) - 30`. Only four arguments exist, so the `session_key` and `user_identity` options of the guide's Python example are missing here. The function is `generateVideoSDKJWT(sdkKey, sdkSecret, sessionName, roleType = 1)`, called like this:

```javascript
const jwtToken = generateVideoSDKJWT(SDK_KEY, SDK_SECRET, SESSION_NAME, 1);
```